**A region in the hostname for AWS review case requests**

Set `AWS_REGION` before requesting compliance review cases through Claude Platform on AWS, because the region is part of the host that receives the call. The request does not go to `api.anthropic.com`. It goes to `aws-external-anthropic.$AWS_REGION.api.aws`, with the path `/v1/compliance/review/cases`, which is the AWS address of the beta List Review Cases endpoint.

```bash
curl https://aws-external-anthropic.$AWS_REGION.api.aws/v1/compliance/review/cases \
    -H 'anthropic-version: 2026-10-21' \
    --aws-sigv4 "aws:amz:$AWS_REGION:aws-external-anthropic" \
    --user "$AWS_ACCESS_KEY_ID:$AWS_SECRET_ACCESS_KEY" \
    -H "x-amz-security-token: $AWS_SESSION_TOKEN" \
    -H "anthropic-workspace-id: $ANTHROPIC_AWS_WORKSPACE_ID"
```